# Design note: halting work in a Managed Agents session with async tools

This note covers a "halt" control for an application built on Claude Managed Agents (beta header `managed-agents-2026-04-01`) with async tools, where the agent's tool calls are made from scripts that it starts.

**A stopped turn is not a halt.** After most stops, such as a refusal or a `billing_error`, the scripts remain open. They have no time limit, and the thread remains `running` while they work, so runtime keeps accruing. At the budget the server ends some scripts itself. Otherwise, the way to end them is to interrupt the agent.

**Option 1: interrupt.** An interrupt makes the server end scripts, and ending a script closes its open calls, even ones that were waiting for our answer. The same closing happens without our action, for instance when the agent ends a script, the server can't resume one, or open scripts exceed the thread's memory limit. A budget cap rule, a script-ending error, or a non-budget stop that fails a workflow run's thread can also cause it.

**Option 2: remove one tool.** On the primary thread, updating the agent's tools to drop the tool of a waiting call closes that call and leaves its script alive. The script gets the error and carries on, so our UI must accept `running` appearing with no event from us. The close may be delayed until the thread's next run, such as after the next `user.message`. During that delay, a confirmation doesn't let the call through.

**Limit in self-hosted sandboxes.** A closed call is not a guarantee there. A worker can still execute a call that the server closed, for example the next time it claims the session. We must not treat either option as proof that the action was prevented in a self-hosted sandbox.